**Q: I'm seeing a `!` line marked CHAIN-BREAK from prefix_diff.py. I've been treating it as an advisory note. Can I skip it?**

Don't skip it: `CHAIN-BREAK` is a real break, and `prefix_diff.py` counts it in its exit status. The script compares consecutive Claude API requests for models with preserved thinking (for example Claude Fable 5.1 or Claude Mythos 5.2), where replayed thinking blocks are validated. The `!` chain line fires when turns you already sent return with their thinking blocks altered in a manner the API rejects, such as a block missing from the middle of the sequence or blocks in a different order. Summarized messages that your harness left in place instead of removing will trigger it as well.